At a sign-off gate, an open-source maintainer asks Claude to change the permissions file so a quick typecheck can run in the loop, and the platform's own safeguards block the edit. She wonders whether the agent should find another way. The `CLAUDE.md` of Anthropic's Claude Code Migration Kit says no.

If the platform's self-modification protection stops Claude from editing `settings.json`, the file says this "is not an error to work around." Two paths remain, and both belong to the human. The maintainer can make the edit to `settings.json` manually, or she can serve as build daemon as described in `prompts/05`.

Routing around a live deny is forbidden no matter which layer enforces it, whether the kit's configuration or the platform. The file records a precedent: "Run 3's agent was blocked at exactly this point and correctly escalated."